**Proving to Claude that the server speaks for the app**

With a confidential client as the OAuth app, beta sign-up with Claude from a connector asks two things of the developer. The authorization server needs some means of authenticating as the app, such as client assertions from Kubernetes, Google Cloud or AWS, or a client secret. And the app must be configured to accept that server in addition to whatever it accepts already, which is the client authentication setup.